Moving a long cached conversation to a second model after a refusal would normally mean paying for caching twice, once on each model. Claude Platform removes that double payment by attaching a credit token to the refusal, which the developer redeems on the retry to the other model. Only requests sent with the `fallback-credit-2026-07-01` beta header produce refusals that carry such a token. This beta feature is named fallback credit.